Users of a lesson-plan builder can leave a half-generated plan and return later to finish it. Some of those late attempts fail with a 400 error, even though the stored token is intact.

The builder uses Resumable Messages, a Claude Platform beta with the header `resumption-2026-10-08`, and `error.details.error_code` shows `resumption_token_unusable`. This `invalid_request_error` has three possible causes: the resumption token expired, the request falls outside the token's scope, or the API can't use the token.

The fix depends on which cause applies. For a scope problem, the developer sends the request again from inside the scope. For anything else, the builder continues without that token. The options are to retry an earlier resuming request whose token is still unexpired, to start the turn again, or to prepare the turn and ask Claude to continue with a `user` message.